**The Claude button's two adjustable properties**

The Claude button starts sign-in or Linked billing in Claude Platform OAuth. It shows the Claude logo ahead of its words and exists in a light and a dark version. A developer has two choices about its look: which version to show and how large to make it. The font, the colors and the logo's size compared with the words are fixed. Claude Platform OAuth is a Beta Service, meaning prerelease software whose endpoints, parameters and behavior can change, and it might not be suitable for production use.